`waypoints/intervention_metadata.json` is the file the clinical-trial-protocol-skill, in Anthropic's anthropics/life-sciences repository, looks for at startup. If it exists, the welcome message reports the protocol in progress in this form:

```
✓ Found existing protocol in progress: [Intervention Name]
  Type: [Device/Drug]
  Completed: [List of completed steps]
  Next: [Next step to execute]
```

The skill can also recover from an interruption: the user restarts it, and it automatically resumes from the last step that was completed.